# Decision guide: using the latency cookbook's numbers for your own case

The latency cookbook in anthropics/claude-cookbooks reports results from `desk_agent`, an eval of an auto-claims assistant doing three jobs: letters, quotes and pre-screens. Four questions decide how to read those results.

**Does your traffic match the blend?** The notebook's blended figures count each job as a third and count levels equally inside a job. A level grades a task's work: A1 to A2 for letters, B0 to B8 for quotes by the number of manual rules that apply, and C0 to C4 for pre-screens by the repair shop's flagged prior claims in the ledger. If your mix differs, re-weight the per-job results.

**Are you resampling?** Use the `cluster` field as the unit. Pre-screens at the same repair shop share a cluster, and each other task forms its own. The field appears in the dicts from `load_items("final")` and on each line of `results/sweep.jsonl`. Like every field except `user_turn`, it does not go to the model.

**Do you want cached or uncached figures?** Every line of `results/sweep.jsonl` has `caching` set to `"on"`. For the baseline without caching, read `results/baseline.jsonl`, where it is `"off"`; three of those tasks also appear in `results/examples.jsonl`, shaped as `baseline_task()` returns them.

**Whose clock matters?** In the sweep log, seconds and first-token seconds (`call_first_token_secs`, which includes thinking) start from the service's timing of each request. The authors subtracted time spent waiting on a step only their harness adds and added 0.13 seconds a call to stand for the network, so your client's timings will differ by your network. `results/race.jsonl`, the final run behind "Putting it all together", follows the same loop rules but was timed by the authors' client with the network included.